**Q: I patched a config by hand this morning and by afternoon the change was gone. Our deployment automation builds that config from a template, so I suspect it overwrote me. Does that match what the On-Call Kit says?**

Yes. The kit's deploy-rollout triage reference, a fictional worked example in anthropics/oncall-kit, says that when a hand-applied fix vanishes within hours and automation manages that config from a template, the automation usually re-applied the template over the manual change. To confirm it, look in the deploys feed for template apply events around the time the fix vanished. The durable fix must land in the template. The manual path only buys time until the next apply.